**Recipe: capping how much of a file Claude sees through the text editor tool**

Goal: let Claude inspect files with the text editor tool while keeping each file view to a fixed length. The recipe uses the Python SDK and `claude-opus-5-6`.

*Step 1: pick a version that accepts the cap.* The cap is the optional `max_characters` parameter, which controls truncation when large files are viewed. It works with `text_editor_20250728` and later versions of the tool. Earlier versions are not compatible with it.

*Step 2: fill in the two identifying fields.* The version string belongs in `type`. The `name` field takes `str_replace_based_edit_tool`.

*Step 3: add the definition to `tools`.* This request sets the limit at 10,000 characters:

```python
client = anthropic.Anthropic()

response = client.messages.create(
    model="claude-opus-5-6",
    max_tokens=1024,
    tools=[
        {
            "type": "text_editor_20250728",
            "name": "str_replace_based_edit_tool",
            "max_characters": 10000,
        }
    ],
    messages=[
        {"role": "user", "content": "Please look for bugs in report.py."}
    ],
)
```

*Step 4: do the cutting yourself.* Your code runs the `view` command, so your code also shortens the output. After reading the file, trim its contents to the number you configured, then send the trimmed text back:

```python
MAX_CHARACTERS = 10000

def view_file(path):
    with open(path) as f:
        contents = f.read()
    return contents[:MAX_CHARACTERS]
```

The constant in step 4 and the value in step 3 describe the same limit, so change them together. If you leave `max_characters` out of the tool definition, the truncation step doesn't apply.